Picture a user sending a follow-up message while an agent's tool call has not yet finished. In the Claude Managed Agents beta, the agent can answer that message and continue its task during the call if one option was chosen when the session was created. The trade-off is that your client has to answer tool calls differently. The option is async tools, switched on by giving `async_tools` (Java, PHP: `asyncTools`; C#, Go: `AsyncTools`) the value `{"type": "enabled"}`.